**A demand letter just landed in my inbox and I have Anthropic's litigation-legal plugin set up. How do I kick off a review, and can I choose the name it gets filed under?**

Run the `/demand-received` skill from the litigation-legal plugin in the claude-for-legal repository. Its argument hint shows a path to the incoming letter and a custom slug:

```
/demand-received [path-to-incoming] [--slug=custom-slug]
```

The slug is the short name used for the folder where the triage is stored, so `--slug` lets you supply your own. The skill's description also says it is meant for moments when a user says "we got a demand letter" or "triage this demand", or shares an incoming demand to evaluate. You can provide a path or drop the document into the session.